`shared.anchor_task` is a key in `differentiation.json`, the file that the `k12-lesson-differentiation` skill writes when it adapts a lesson into below, at and above proficiency-level tiers. The skill comes from Anthropic's GitHub repository anthropics/k12-teacher-skills. In the skill's ELA (English language arts) mapping, this key holds two things together: the shared text and the essential question.

```
shared.anchor_task: the shared text + essential question
```